A Minecraft bot that drops its link to the event server produces "bot is not connected to the relay"; reconnection is automatic within seconds, and only a lasting failure calls for `./setup.sh --restart`. When an old bot left by a previous clone occupies port 8088, the symptom is "Cannot GET /view", and either that restart or `/cwc-fix` clears it. For breakage in general, the choices are `/cwc-fix` inside Claude Code or `./setup.sh --restart && rm -f .agent_cache.json`. These remedies belong to Agent Battle, Anthropic's workshop on Claude Managed Agents.